# Worked example: removing a workspace from a federation rule in the Claude API

An administrator wants to take one workspace off a federation rule. The Claude API endpoint for this job is Remove Federation Rule Workspace.

**The request.** The call uses the `DELETE` method, and its path carries two identifiers, one for the rule and one for the workspace:

```
DELETE /v1/organizations/federation_rules/{federation_rule_id}/workspaces/{workspace_id}
```

The administrator fills in `{federation_rule_id}` and `{workspace_id}` and authenticates with an OAuth access token that has the `org:admin` scope. An Admin API key would not work here, because the endpoint does not accept one.

**The response.** The endpoint returns a `WorkspaceRemoveResponse` object with three fields. With placeholders standing in for the two IDs, it has this shape:

```json
{
  "type": "federation_rule_workspace_deleted",
  "federation_rule_id": "<tagged ID of the federation rule>",
  "workspace_id": "<tagged ID of the workspace named in the delete request>"
}
```

The `type` field holds `"federation_rule_workspace_deleted"`, which is also its default. Both `federation_rule_id` and `workspace_id` are strings. The first is the tagged ID of the federation rule, and the second is the tagged ID of the workspace that the delete request named.

**Sending it twice.** Suppose the administrator is unsure whether the call went through and sends the same `DELETE` again. Removal through this endpoint is idempotent, meaning that repeating the request has the same effect as making it once.